`ZOOM_REDIRECT_URI` appears in the environment variables hub of the Zoom plugin for Claude as the `.env` key for user-level OAuth apps. That hub, a file in the anthropics/knowledge-work-plugins repository, maps common variables to their typical Zoom products and to the place each value is found. For this key, the location it gives is Zoom Marketplace -> OAuth redirect/allow list.